Someone who wants to ask Claude about a Franklin Templeton fund or product, locate available fund documents, or search recent investment research can do so through a plugin in the Claude marketplace. Its scope is public material, namely fund information, fund document links and the investment insights that have been published. The plugin is named Franklin Templeton Funds and Insights.